A support engineer at a logistics company, Tunde Bakare, receives a ticket that contains only an identifier and the question, "What is this collection of add-ons?" He would prefer to look up that one item instead of reading through everything his organization has.

For a single lookup, the Claude API offers Get Plugin Marketplace, which retrieves a plugin marketplace by its ID. Plugin marketplaces are where Plugins live. The ID goes in the path of a GET request:

```
GET /v1/organizations/plugin_marketplaces/{marketplace_id}
```

Tunde replaces `{marketplace_id}` with the identifier from the ticket and sends the request. The HTTP method matters here, because the same path also accepts POST. A POST to it is the Update Plugin Marketplace endpoint, which sets a default installation setting, while GET is the one that retrieves the marketplace.